**Our #random channel keeps pinging Claude and I want it to stop responding there. Removing the channel from Claude Tag is the way to do that, right?**

That's the wrong tool for this goal. To keep Claude out of a channel, change the channel's settings and turn Claude off.

Removal fits two other situations: you are retiring a channel that used Claude, or you no longer need the channel's sessions or memory. It deletes that data from Claude Tag, and a removed channel inherits whether Claude is on, so Claude could start answering again.

A third option is a channel reset, which clears the channel's settings but keeps its sessions and memory. If you automate any of this, note that the Claude Tag API is in beta and for Claude Enterprise organizations only.